A workload that needs more than 200K tokens of context has to take the platform into account. Microsoft Foundry offers a 200K-token context window for Anthropic's Claude Opus 4.8, whereas three other platforms provide 1M tokens by default: the Claude API, Amazon Bedrock and Google Cloud. The model is the same, `claude-opus-4-8`, but Anthropic's changelog gives Foundry a smaller figure than the rest.